**Typography in the Canopy build plan**

The Canopy build plan in Anthropic's archived riv2025-long-horizon-coding-agent-demo repository assigns three font families to the JIRA-like app Canopy: Space Grotesk for headers, DM Sans for body text, and JetBrains Mono, falling back to SF Mono, for monospace. Page titles are 24px at font-weight 600 and body text is 14px at font-weight 400. Line heights are 1.2 for headers, 1.5 for body and 1.7 for descriptions and long text.